`allowedWorkspaceFolders` is a managed-configuration key for Claude Desktop on 3P (third-party deployments), labeled "Allowed workspace folders" in the app and available since version 1.2581.0. Its value is an array of objects, each naming a folder that Claude can use. Leaving the key unset allows all folders, while an empty array allows none. Claude gets read and write access to every listed folder unless that entry's `mode` is `ro`. The list only partly limits shell commands in Code, the part of the app that runs Claude Code sessions.

```json
{"allowedWorkspaceFolders": [{"path": "~/projects"}]}
```